**Q: I've designed plenty of service APIs. What does an agent have to define to describe a capability in Datadog's Temper?**

Temper, Datadog's kernel that verifies and deploys agent-written specifications, describes each capability with three contracts:

- **Behavior:** the states, the transitions, the preconditions, and the safety properties that must hold.
- **Data contract:** the entity types, their properties, and the actions each type supports. It is published in machine-parseable form so an agent can discover the full API without documentation.
- **Authorization:** default-deny, scope-based approval. Denials are recorded as pending decisions that a human can approve and hot-load into the policy engine.